# Memo: SDK version audit before adopting message threads

**To:** service owners
**Re:** which clients can use the Messages API message threads beta

Message threads let a long conversation send only its new messages on each turn, because the server holds the earlier ones briefly. Before scheduling the work, compare your installed Anthropic SDK with this table. The listed release is the earliest that includes three things: the thread helper, the `thread` request parameter, and the tool runner's `thread` option.

| Language | Package | Minimum |
| --- | --- | --- |
| Ruby | | 2.2.0 |
| PHP | | 1.2.0 |
| C# | `Anthropic` | 13.2.0 |
| Java | | 3.2.0 |
| Go | `github.com/anthropics/anthropic-sdk-go/v2` | v2.2.0 |
| TypeScript | `@anthropic-ai/sdk` | 1.2.0 |
| Python | `anthropic` | 2.2.0 |

**Rust services.** Rust is missing from the table because its SDK offers the `thread` parameter without a helper. Plan extra time for these services.

**Where the extra time goes.** Mostly into recovery. A thread is best-effort, and the API can decline to continue it. In the seven languages above, the helper reacts to any of three errors by resending the entire conversation once:

- `thread_not_found`
- `thread_already_continued`
- `thread_continue_in_flight`

A Rust service has no such automatic replay and must write its own: keep every message, and send the full conversation in a new create request (`"thread": {"type": "create"}`) when the thread can't be continued. It must also put the `message-threads-2026-08-12` beta header on each request, which the helper would otherwise add.